One Claude Mythos model is listed for Messages API classifier refusals (declines issued by Claude's safety checks) on Amazon Bedrock (bedrock-runtime) while missing from the other Bedrock platform, Amazon Bedrock. It is missing from Claude Platform on AWS and from Microsoft Foundry (hosted on Azure) as well. Beyond bedrock-runtime, the cloud platforms that do list it are Microsoft Foundry (hosted on Anthropic) and Claude Models on Google Cloud. That model is Claude Mythos 5.2.